**`cache_control`, `defer_loading`, `input_examples` and `strict`**

`cache_control`, `defer_loading`, `input_examples` and `strict` are optional fields on the tool definitions `computer_20241022`, `computer_20250124` and `memory_20250818` in the Claude API beta Messages endpoint (POST `/v1/messages`). `cache_control` takes an ephemeral cache control object (`BetaCacheControlEphemeral`) or null. `defer_loading` and `strict` are booleans, and `input_examples` is an array of maps.

```json
{
  "type": "memory_20250818",
  "name": "memory",
  "defer_loading": true,
  "strict": false
}
```